At a marketing agency, the administrator who runs workplace software already has rules that monitor what staff put into their everyday applications. The agency now uses Claude Enterprise, and she wants those same rules to cover what people type and upload there, without writing a new set.

The Claude Compliance API, which powers the security and compliance integrations Anthropic introduced on May 21, 2026, provides conversation content as one of its two data types. This content includes chats, uploaded files and projects. According to Anthropic, access to it lets admin teams apply to Claude the same security, monitoring and DLP (data loss prevention) policies that they already use for other workplace applications. Conversation content comes from Claude Enterprise; the API's other data type, activity events, covers both Claude Enterprise and the Claude Platform.